`path_prefix="/notes/"` limits `client.beta.memory_stores.memories.list` to memories under `/notes/` in a Claude Managed Agents memory store, a public-beta collection of text files kept across sessions. The value should include a trailing slash. Written that way, it matches `/notes/a.md` and does not match `/notes_backup/old.md`, even though both paths begin with the same letters. In the Python SDK, with `store` being the memory store object:

```python
for m in client.beta.memory_stores.memories.list(store.id, path_prefix="/notes/"):
    print(m.path)
```